**Q: We run Claude Tag across two Slack workspaces and dozens of channels. Do I really have to attach the same connectors and repositories to each channel one at a time?**

You don't. Put them in a bundle, a named set of connectors, repositories, domains, plugins, and instructions that you add to more than one place. Claude Tag (Team and Enterprise plans) passes bundles down three levels: Slack, then workspaces, then channels.

On the **Channels** tab under **Claude's access** at `claude.ai/admin-settings/claude-tag`, the **Slack** page holds settings for every workspace and channel. A workspace or channel inherits what's set above it, and its own instructions and access add to what it inherits. To give one channel more, open its page, click **Add** under **Claude's access**, and pick **Bundle**. Models work differently: a workspace's or channel's own model replaces the inherited one.